**Q: In the engineering-workflow example plugin, the agent is a JSON config like plugin.json, right?**

No, it's a Markdown file. In the `engineering-workflow` template from the create-cowork-plugin skill (part of Anthropic's knowledge-work-plugins repository), the agent lives in the `agents/` folder as `ticket-analyzer.md`. The file opens with frontmatter, a block of settings between `---` lines, holding five fields: `name`, `description`, `model`, `color` and `tools`. The body text after the closing `---` is the agent's instructions. A shortened version, with the description's example blocks and most of the body removed, looks like this:

```markdown
---
name: ticket-analyzer
description: Use this agent when the user needs to analyze tickets, triage incoming issues, or prioritize a backlog.

model: inherit
color: cyan
tools: ["Read", "Grep"]
---

You are a ticket analysis specialist. Analyze tickets for priority, effort, and dependencies.
```